**Q: So once we award the black oxide job, the customer's quote from Claude for Manufacturing itemizes the finisher and what they charge us, right? I assumed the whole line just carries through.**

No, that detail does not reach the customer. In the Claude for Manufacturing plugin, when an awarded supplier bid flows from the `supplier-quote-request` skill into the `quote-build` skill as an outside-processing line, the supplier's name and price stay internal. `quote-build` cites the line on the internal sheet, while the customer quote carries the finished-part price only. With the plugin's sample line, the name Example Finishing and the unit prices of 3.10 USD at 50 and 2.20 USD at 200 would remain internal and would be absent from the customer quote.